Unlike most agent identity settings, `agent_identity.direct.audiences` has no environment variable, so it goes in the YAML settings file of the self-hosted Claude Managed Agents server. That file is `compose.config.yaml` with Docker Compose, or the `server.config` value of the server Helm chart on Kubernetes. The setting has no default and lists the receivers that can get an agent token. An entry pairs an `audience` URL with `urls`, the URL prefixes of the MCP servers belonging to that receiver.